Removing a developer from the Claude Console org is the cleanup step after a Claude Code migration to Claude Enterprise has been validated; rotating the developer's keys is the alternative. Removal revokes the person's Console login tokens and disables their Claude Code workspace key, which ends Console billing from interactive use. It does not disable API keys that the developer created in other Console workspaces, so review and disable those separately. No automated rollback exists, so wait until Enterprise access is confirmed to work before removing anyone.